**Q: I just redeployed the old release of self-hosted Claude Managed Agents and everything came up. Can I turn my clients back on?**

Run one check first. A clean start doesn't show that an agent can do work, so test that before clients send traffic:

1. Restart any port-forward that you stopped during the rollback.
2. Restart any workers that you stopped.
3. Start a session and ask the agent to run a command.

If the command runs, start your clients again. If it doesn't run, or if an earlier step of the rollback failed, keep the clients stopped and troubleshoot the deployment. The same check applies to Kubernetes and Docker Compose deployments.